**Editing an issue in place in Canopy**

To reword an issue's summary, a user clicks it, makes the edit and clicks away, which saves the change. To hand the issue to someone else, the user clicks the avatar. A dropdown inside the card or row changes the status, and a + button in a column header adds an issue. These four behaviors are among the quick actions specified for Canopy, the JIRA-like app described by `prompts/canopy/BUILD_PLAN.md` in Anthropic's archived repository `riv2025-long-horizon-coding-agent-demo`.